A retail chain's HR director has a federal overtime estimate for a store manager's team and wants to know whether the store's location could change it.

It could. The wage-hour-qa skill in Anthropic's claude-for-legal employment-legal plugin includes a step called the state overlay. It notes that many states have longer lookback periods, higher overtime multipliers such as daily overtime and double-time, and different regular-rate rules than the FLSA.

The skill tells Claude to check state wage-and-hour law for the jurisdiction identified in Step 1 of its workflow, which for a specific employee is where that person works. Claude is then to flag where state law compounds federal law (a higher cap) or replaces it (a different rate). The skill names California, New York, Massachusetts and Washington as the most frequent overlay hits.